"Measure before you ship" is a best practice for adaptive thinking on Claude Platform, the feature that lets Claude settle on whether and how long to think for each request. The method is a paired run: send the same requests once with the change and once without it. Four things get compared between the runs: how often Claude thinks, output tokens, latency, and answer quality.